**Q: Could Claude Code Action push to some unrelated branch in my repo?**

By default it cannot. Claude Code Action lets Claude push only to the branch it was set up on, and that branch follows from the trigger. For an issue or a closed pull request, it is a new branch created for the work. For an open pull request, it is that pull request's own branch. "Push to Other Branches" appears in the documentation's list of things Claude cannot do. The same documentation notes that in auto mode, the default, a tool call outside your allow rules can still run if the safety review passes it, and it recommends `--permission-mode acceptEdits` for a strict list.